For an hour, a developer at a music school has reread her own server's output, looking for why the practice-plan agent fails on each message. She hasn't yet looked at what the relay between her server and the model recorded.

That record is the next place to check. When all turns fail in self-hosted Claude Managed Agents, confirm the model gateway's address and credential, and also read the gateway's own log. It can show that the gateway refuses part of the request. In that case the fix is on the gateway: have it meet the model gateway requirements for self-hosted Claude Managed Agents.

One more refusal produces the same symptom. A gateway that rejects streamed calls fails every turn while streaming is on. Make it accept those calls, and turn streaming off only if it can't.